On Monday a team lead learns that an agent was halted automatically on Friday night and that nobody was told. The openshell-policy reference in `anthropics/claude-quickstarts`, for Claude Managed Agents on NVIDIA OpenShell, sends no alerts. A proposed network rule left for a person, a tripped breaker (the automatic stop of a session) and a dead audit collector are each only a line in a file or a terminal.

Its README advises watching the agentpolicy ledger, `state/ledger.jsonl`, for three patterns:

```
"action": "escalate"
"kind": "stop"
"kind": "audit_gap"
```

Any notification built on those lines is the operator's to set up. The README also advises running the services under a supervisor that restarts them, so that one which dies comes back without waiting for someone to notice.